Workspace geo has one available value on Claude Platform today, `"us"`, and it is permanent. The setting determines where a workspace's data is stored at rest and where endpoint processing such as image transcoding and code execution occurs. It is fixed when the workspace is created and can't be changed afterward. Inference geo, which controls where the model runs and can be chosen per request, is an independent setting.